**Q:** Odd bug. Messages API, async tools, `claude-opus-5-6`. My `run_tests` call was still running, the agent read a build log containing "all tests passed", and it reported success. Is there a parameter that stops this?

**A:** No, the API can't prevent it, so your design has to plan for it. An async call is one that you answered with a `tool_result` whose `status` is `"running"`, with the real result to follow later. During that gap, text in another tool's output can look like the running call's result, and Claude sometimes treats it as the real one. Your log may have been harmless, but an attacker who can write to a log or ticket could plant such text deliberately. Treat all tool output as untrusted, and gate anything risky on your own record of the test outcome.